**Q: claude.ai: how do I list just the connectors that open an app in the chat?**

Open the **In-chat UI** list in the Connectors directory, at https://claude.ai/directory/in-chat-ui. That list narrows the directory to interactive connectors, which are the ones that let Claude display an app from the connected service inside your conversation so you can click, filter, or edit there.

The same list is the route in both claude.ai on the web and the Claude desktop app. The label to look for is **In-chat UI**. Claude for iOS and Android reach it differently: there you open the directory from the **+** menu in the message box and pick **In-chat UI** in the sort and filter menu.